Viktor teaches a programming course and built a code-explainer for Claude Code. While it is in use, he wants Claude to have no way to run shell commands. His first attempt was to leave `Bash` off the list of approved tools and hope that counted as a ban.

It doesn't. The explainer is an Agent Skill, and the list he edited is `allowed-tools` in the YAML frontmatter at the top of SKILL.md. That field only pre-approves tools so Claude can skip the permission prompt. Tools missing from it remain available through the normal permission settings.

Taking tools away is the job of a separate Claude Code frontmatter field, `disallowed-tools`. It removes the tools you list from the set Claude can use while the skill is active. Viktor should add `disallowed-tools` to his frontmatter and list `Bash` there.